**Access token validation after a workload authorization grant exchange**

Access token validation at the MCP server works the same for Claude Managed Agents as for any other caller. In the beta workload authorization grant flow, Anthropic sends a signed JWT (the grant) to the authorization server's token endpoint. That server verifies the grant and issues a bearer access token whose audience is limited to the `resource` value. The MCP server then validates that access token as it would any other access token.